To offer Claude a browser in a request that you send yourself, with no tool runner driving the loop, the browser toolset (beta in the Claude Python and TypeScript SDKs) has to appear in `tools`. How it gets there depends on the language. A Python caller puts the toolset object straight into the list, with no conversion step:

```python
response = client.beta.messages.create(
    model="claude-opus-5-6",
    max_tokens=1024,
    tools=[browser],
    messages=messages,
)
```

A TypeScript caller serializes the object first and writes `tools: [browser.toJSON()]`.